A freelance consultant, Tomasz, manages LinkedIn ads for two clients. For the first he has only the files exported from Campaign Manager. For the second he would like to work with the account as it stands today, but he is nervous that a tool might alter a running campaign without his say.

Both cases are covered by LinkedIn Ads Skills by PaidSync.ai, a plugin in the Claude marketplace. Its skills work in two ways: from the user's LinkedIn Campaign Manager exports, or live through the PaidSync connector that comes bundled with the plugin. Tomasz can use exports for the first client and the live connector for the second. On his worry about unwanted edits, the plugin's listing states that "the skills ask for your approval before any change," so by that description a change waits for his yes.